Four variables make up the web embed configuration for Zoom Virtual Agent, as listed by the Zoom plugin's virtual-agent skill in the anthropics/knowledge-work-plugins GitHub repository. The campaign SDK script needs a Virtual Agent API key, and that key goes in `ZVA_API_KEY`. The other three names under the skill's Web Embed Runtime heading are `ZVA_ENV` for the deployment region, `ZVA_CAMPAIGN_ID` for an optional campaign identifier, and `ZVA_ENTRY_ID` for an optional entry ID path.